A solo developer sells a flashcard generator built on Claude and winces at the projected cost of improving it against a 300-case eval. Deleting half the cases at random looks like the quickest saving.

Four levers lower the cost of an eval hill-climbing loop: fewer rounds, fewer reps (repeat passes over the cases), a cheaper judge model for grading, or trimming to the discriminating cases. The last one replaces random deletion with a procedure:

1. From the baseline run, rank cases by cross-rep variance, meaning how much a case's score differs between reps.
2. Keep the top K cases and iterate on those.
3. At the end, run the full set on both the baseline and the winning version to confirm.

The trim is an explicit, agreed choice. Whatever set is picked, the default is to run that same set every round.